In Workload Identity Federation, `discovery` is a JWKS source mode, one of the ways a federation issuer gives Anthropic its public keys, and it works only with a public issuer. An Idira Secure Workload Access issuer that Anthropic can't reach does not meet that requirement. To let such workloads call the Claude API, supply the trust domain's public keys through another JWKS source mode.